Size is not the only thing that brings an account into SOX 404 scope as significant. Complex accounting counts, with revenue recognition, derivatives and pensions as examples. So does exposure to fraud, which applies to cash, revenue and related-party transactions. A history of misstatements or audit adjustments, heavy reliance on management judgment or estimates, and a new account or significantly changed process complete the set. The `audit-support` skill in Anthropic's finance plugin groups these five as its qualitative factors, alongside a separate list of quantitative ones.